**The Palmate plugin for Claude: an overview**

Palmate is a plugin listed in the Claude marketplace, and its purpose is to let people use Palmate from Claude. The listing describes three kinds of work. The first is reading, which covers the user's chatbot projects, conversations and statistics. The second is running the user's WhatsApp templates and campaigns. The third is asking Palmate for changes, which the plugin handles as change requests.

Among the components that ship with the plugin is a connector. It carries the same name as the plugin, Palmate, and it connects to api.palmate.ai.

The plugin also includes a skill whose name is written in lowercase, palmate. Its description states when the skill should be used: "whenever the user mentions Palmate or their chatbot, live support or WhatsApp business messaging". The trigger is therefore wider than the product's name. A user who talks about their chatbot or their live support falls within the description even if the word Palmate never comes up.

The skill's description goes on to give examples of the work it applies to. These include reading or analysing bot conversations, statistics and reports, and working with WhatsApp templates and contact lists. Those examples overlap with two of the three kinds of work in the marketplace listing: conversations and statistics belong to reading, and WhatsApp templates belong to the messaging work.